An engineering manager has read the blank templates for a language migration and cannot picture what finished paperwork looks like. She also wants some record that the process has been tried.

Anthropic's Claude Code Migration Kit includes both. Its `examples/` directory holds a complete example run, with a filled-in rulebook, inventory, diff report and parity scripts. She can set the filled-in rulebook and inventory beside the kit's `templates/RULEBOOK.md` and `templates/inventory.tsv` to see how they get completed.

For the record of trials, she opens `RUN-NOTES.md`, which the README describes as "receipts from this kit's own test runs." The README points to that file when it says that, in testing, the catches came from the review topology, the arrangement of reviews in the process, which also accounts for most of the cost multiplier.